**Mixing models and tool sets inside one session**

A developer may want a lead agent on one Claude model and a narrow worker on a smaller one such as Claude Haiku 5.5, each with different tools. Claude Managed Agents (beta) allows this within a multiagent session because no agent is forced onto another's setup. The worker's model, system prompt, tools, MCP servers and skills are read from the worker's own config, and its conversation history accumulates apart from the lead's. The context-isolated event stream that holds all of this for one agent is called a thread.